**How sub-resources inherit IAM actions on Claude Platform on AWS**

Claude Platform on AWS controls access with AWS IAM, and each API route maps to an action in the `aws-external-anthropic` namespace. Sessions, vaults and memory stores all have nested resources, and those nested routes reuse the `Get` and `Update` actions of their parent.

Sessions show the pattern most fully. `GetSession` authorizes every read below `/v1/sessions/{id}`: `/events`, `/events/stream`, `/resources`, `/resources/{id}`, `/threads`, `/threads/{id}`, `/threads/{id}/events` and `/threads/{id}/stream`. Writes below a session fall to `UpdateSession`. It covers `POST /v1/sessions/{id}/events`, `POST /v1/sessions/{id}/resources`, both `POST` and `DELETE` on `/v1/sessions/{id}/resources/{id}`, and `POST /v1/sessions/{id}/threads/{id}/archive`. CloudTrail logs all of these session calls as Data events.

Vault credentials follow suit. Listing them with `GET /v1/vaults/{id}/credentials` or fetching one with `GET /v1/vaults/{id}/credentials/{id}` takes `GetVault`. Creating, updating, archiving or deleting a credential takes `UpdateVault`.

Inside a memory store, `GetMemoryStore` lets a caller list and read both `/memories` and `/memory_versions`. `UpdateMemoryStore` lets it create, update and delete memories, and redact a version with `POST /v1/memory_stores/{id}/memory_versions/{id}/redact`.

The consequence is that the HTTP method on a nested route does not predict the verb of the action. A `DELETE` on a session resource, a credential or a memory is an update to the parent. Removing one credential therefore requires `UpdateVault` instead of `DeleteVault`, and removing one memory requires `UpdateMemoryStore` instead of `DeleteMemoryStore`.